An estimate of 750k words per 1M tokens holds only for Claude models that predate Claude Opus 4.7. A developer sizing documents for a newer model should plan on about 555k words, equivalent to some 2.5M Unicode characters, for each 1M tokens. A 200k-token window, for reference, holds roughly 150k words. The drop from 750k to 555k words comes from the tokenizer introduced with Opus 4.7, which is the current Claude tokenizer.